**Checking one small team**

Tomás manages a twelve-person research squad inside a large manufacturer. His internal dashboard walks through the spending caps of thousands of employees just to pick out his twelve.

For a Claude Enterprise organization, List Effective Spend Limits in the Claude API can be narrowed to named members. The `user_ids[]` query parameter of `GET /v1/organizations/spend_limits/effective` restricts the report to the members listed. Each entry is a tagged user ID, the identifier that begins with `user_`.

```bash
curl -G https://api.anthropic.com/v1/organizations/spend_limits/effective \
    --data-urlencode "user_ids[]=user_01WxYzAbCdEfGhJkMnPqRsTu" \
    -H 'anthropic-version: 2026-10-21' \
    -H "Authorization: Bearer $ANTHROPIC_API_KEY"
```

The parameter holds at most 100 entries, which covers his squad easily; a list of 250 IDs would not fit into a single request. Claude Console organizations are not supported by this endpoint.